With a Salesforce app's Consumer Key and Consumer Secret in hand, the next job is giving them to Claude Tag. They go into a connect form, which is saved with the **Connect** button; if this is the first Salesforce credential, saving switches it on across all workspaces and channels. To open that form, go to **Organization settings > Claude Tag > Claude's connectors**, click **Add**, and choose **Salesforce**.